Observation is only part of what request hooks in the Anthropic SDK allow. The request that reaches the HTTP client can be a substitute for the one that the SDK first handed over, and the response passed back toward the SDK can be a substitute for the one received from further down the chain. Both substitutions are made by middleware: it can replace the outgoing request, and it can return a replacement in place of the next handler's response.